Every Friday, Tomasz, a site supervisor for a renovation company, asks Claude to turn his rough notes into a progress report. Some weeks he remembers to mention the order of headings and some weeks he forgets, so the reports come out in different shapes.

Skills address this. Anthropic describes them in one line: "Skills let you teach Claude your workflows once and apply them consistently." Once the report routine is taught to Claude as a skill, Tomasz no longer has to restate it each Friday, and Claude applies the same workflow each time. To learn how to make one, he can download "A complete guide to building skills for Claude," published by Anthropic on January 29, 2026, which explains how to build, test and distribute skills.